The `Unable to read managed policy settings.` error in Claude Code has a variant whose first line names `allowedProviders`, the managed setting that lists permitted API providers. This variant appears outside startup. When a deployed managed settings source exists but can't be read, for a reason such as an I/O error rather than an operating system denial, and no other admin source supplies a policy, Claude Code uses it to refuse three things: sign-in flows, API requests from a session that is already running, and the `claude gateway` server.